To see what an approval policy would decide on GitHub pull requests before enforcing it, use observe mode in Claude Approvals, which is the recommended starting point. Expect charges during this trial, because observe mode is billed. What starts the agent is a policy file placed in the repository. Claude Approvals belongs to Claude Ship, Anthropic's set of pull request agents for Team and Enterprise plans, and is in public beta.